Seeing which files belong to a Zoom Team Chat legal hold matter and downloading those files are separate API operations, each with its own granular OAuth scope. As recorded in the granular scopes reference that ships with the Zoom plugin in Anthropic's knowledge-work-plugins repository, listing a matter's files goes with the first scope below and downloading them goes with the second:

```
team_chat:read:list_legal_hold_matter_files:admin
team_chat:read:legal_hold_matter_file:admin
```